# Decision guide: who pays and which credential to use in Claude API linked billing

Linked billing (Claude Platform OAuth, beta) lets an app bill a linked customer's Claude organization for Claude API requests. A request that bills a customer authenticates as the app's operator service account or with that customer's access token. Some kinds of work narrow the choice.

**Are you paying for the request yourself?** Use the operator service account. A customer's access token combined with `bill_to: "self"` returns 400 `invalid_request_error`.

**Does the request concern a different customer than the token's owner?** A customer's token can name only that customer's user profile. Naming another one returns 400 `invalid_request_error`.

**Does it use billable code execution features?** A customer can't be billed for it. The attempt returns 400 `invalid_request_error`. Send it as the operator service account, billed to you.

**Is it going through Message Batches?** Two separate limits apply:

- The endpoint doesn't take a customer's access token. Using one there, or on any other endpoint that doesn't accept it, returns 403 `permission_error` with no error code. Authenticate as the operator service account.
- A request inside a batch can't bill a customer. It shows up as an `errored` batch result holding `invalid_request_error`. Send it billed to you.

**Has Anthropic limited your organization to billing customers?** Then Message Batches is unavailable: creating a batch returns 403 `permission_error` with no error code. Such an organization can't pay for requests itself, so the "billed to you" fixes above don't work for it.